**Q: I've worked from Zoom's native Meeting SDK docs for years. I assume the Unreal wrapper's methods take the same inputs and return the same outputs, so those docs are enough. Right?**

Not for methods the wrapper has modified. The Unreal join/start pattern in the partner-built Zoom plugin for Claude (anthropics/knowledge-work-plugins) covers this among its Blueprint/C++ guardrails: "For modified wrapper methods, verify input/output differences from native docs." The wrapper is the layer through which Unreal code calls the Meeting SDK. Where it has changed a method, compare what that method accepts and what it returns with the native documentation's description before relying on it.